**The long startup warnings got shorter**

Yuki's onboarding notes for new teammates say to watch for long permission warnings on stderr when launching Claude Code interactively. A new hire on the latest version sees only brief rows below the startup banner and asks whether something is broken.

Nothing is. Before v2.1.305, an interactive Claude Code session printed the full "matches no known tool" and "is not matched by file permission checks" warnings on stderr. From v2.1.305, the session shows rows instead:

```text
⚠ Deny rule Bsh matches no tool · check for typos
⚠ Deny rule Write(docs/**) never matches · use Edit(docs/**)
```

Rows appear for deny and ask rules; an allow rule shaped like `Write(docs/**)` gets no row, and the full file-path warning goes to the debug log. Non-interactive runs with text output still print the longer forms on stderr. Yuki updates her notes to mention `/permissions` for locating a flagged rule.